No currency conversion is needed when reading a cutoff like 200 or 1,000 for failed transactions: the figure counts units of whichever currency the business uses for its invoices. Such numbers are described as "attention lines, not legal ones." This is how the business-pulse skill, part of Anthropic's Small Business plugin, treats every amount threshold in its `thresholds.md` reference file.